Kwame, a field technician, has a laptop on his bench that is due to be wiped and rebuilt. Its owner, a sales manager, uses Claude in Office every day and asks whether a copy of her conversations and setup can be saved first.

Claude for Microsoft 365 Install, a plugin in the Claude marketplace, has a command meant for this moment:

```
/export-data
```

It exports a copy of a user's data from the Claude Office add-in. Four things are covered: chat history, skills, MCP registrations and settings. Timing matters, because the command is described for use before a machine is rebuilt. Kwame therefore runs `/export-data` for the sales manager while the laptop is still intact, and he starts the rebuild once the copy has been exported.